`stop_reason: budget_reached` appears alongside the `idle` status when a Claude Managed Agents session has reached its session budget, the hard spend cap set at creation. The value describes a pause. The session has not moved to `terminated`, and both its history and its sandbox remain intact. To continue, the developer changes the cap or removes the budget, and the paused work then resumes automatically.